**For Idira SWA with spiffe-helper, does `ANTHROPIC_IDENTITY_TOKEN_FILE` want the token's contents, the directory, or what?**

It wants the path to the file. spiffe-helper writes the JWT-SVID, the short-lived identity token from Idira Secure Workload Access (SWA), to the file named by `jwt_svid_file_name` under `cert_dir` in `helper.conf`. With `cert_dir = "/run/swa-agent/anthropic"` and `jwt_svid_file_name = "token"`, set:

```bash
export ANTHROPIC_IDENTITY_TOKEN_FILE="/run/swa-agent/anthropic/token"
```

spiffe-helper replaces the token before it expires, and the Anthropic SDK rereads the file each time it needs a new access token through Workload Identity Federation, so it picks up the current JWT-SVID. Make the file readable only by your workload, because any process that can read it can call the Claude API as your workload.